**My history is built and the tool results are in. For the follow-up call to Claude on Bedrock, what exactly has to be in the request?**

Two elements go into the final call to Claude on Amazon Bedrock after you run tools. The first is the complete message history, in the order user → assistant → user: the question, Claude's tool request, and the message with your tool results. The second is the original tool schemas, the same tool descriptions you supplied earlier.

Using the `chat` helper from the Claude Academy Amazon Bedrock course in Python:

```python
text, parts = chat(messages, tools=[get_current_datetime_schema])
```

`messages` is the full history, and `get_current_datetime_schema` describes the `get_current_datetime` tool. Don't omit the schemas, since without them Claude would be confused about the tool references in the history.